**Hitting a usage limit in the middle of a multi-agent run**

Reaching a usage limit used to cost a running Claude Code workflow the agents caught by that limit, since they were dropped. The September 14, 2026 release, Claude Code 2.1.271, swapped that outcome for a pause: work stopped at the limit and picked up again on its own after the reset. This pause-and-resume handling applied to dynamic workflows.